A wealth management researcher opens an SEC filing and sees the ¥ sign beside the totals. She assumes yen, then wonders whether the sign could mean something else.

It can. The currency table in the SEC Filings Data Extraction Reference, part of the 3-statement-model skill in Anthropic's anthropics/financial-services repository, lists ¥ for two currencies:

| Indicator | Currency |
|---|---|
| $, USD | US Dollar |
| €, EUR | Euro |
| £, GBP | British Pound |
| ¥, JPY | Japanese Yen |
| ¥, CNY, RMB | Chinese Yuan |
| CHF | Swiss Franc |
| CAD, C$ | Canadian Dollar |

Because the symbol is shared, the letter codes are what separate the two: JPY for the Japanese Yen, CNY or RMB for the Chinese Yuan. She can confirm on the cover page, in the statement headers or in Note 1, then set the model currency to match the filing.